**Design note: running the monthly sales analysis in Claude Cowork**

*Context.* Each month an analyst receives a raw sales export, cleans it, looks for anomalies, and delivers a workbook with charts. This note proposes handing the job to Claude Cowork, the agentic feature of paid Claude plans.

*Why Cowork fits.* Cowork is intended for work that is complex, has several steps, and benefits from file access and a long execution time. Data analysis and document creation are two of its main use areas, alongside research and file management, and this job draws on both.

*Stages mapped to capabilities.*

- Preparation: Cowork cleans, transforms, and processes datasets.
- Statistics: it performs outlier detection, cross-tabulation, and time-series analysis on data files, which covers unusual orders, region-by-product tables, and month-over-month trends.
- Visuals: it generates charts from the data.

*Output format.* The request should name Excel. Cowork can generate Excel files in which VLOOKUP formulas work, conditional formatting is applied, and content is split across multiple tabs, a step beyond CSVs that still need repair.

*Usage cost.* Every step Claude takes uses tokens, so a multi-step task consumes more usage than a quick question. Three practices address limits that are reached quickly:

1. Submit cleaning, analysis, charting, and the workbook as one task, since they are related.
2. Begin a new conversation for anything unrelated, so that Claude isn't carrying extra context.
3. Monitor consumption in Settings > Usage.

*Caution.* Claude takes real actions on the files it is permitted to access, so the analyst reviews its planned actions before allowing it to proceed.